The Description-Discernment loop lesson in Claude Academy's Teaching AI Fluency course includes a reflection with two questions for instructors. One asks which approaches best fit their learning objectives for their students. The other asks which approaches best fit their personal teaching style and preferences. The reflection follows the exercise in which the instructor drafts a lesson plan for teaching the loop.